For every current member of an organization, the Claude Compliance API reports an identifier, contact address, name, account creation time and role. The address and name are the user's present ones, found in `email` and `full_name`. The identifier is a tagged ID such as `user_01WxYzAbCdEfGhJkMnPqRsTu`, found in `id`. The creation time is in `created_at` and the role in `organization_role`. These five fields make up each object returned by the List organization users endpoint, `GET /v1/compliance/organizations/{org_uuid}/users`.